Sage, the Epilepsy Foundation's Claude-powered assistant, is treated as a diary by many of its power users, according to David-Alexandre Jost, the Foundation's Chief Technology and Innovations Officer. He said this stood out in the Foundation's weekly analysis of conversations. These users want Sage to remember, because a lot of people in the community live with cognitive challenges and can find a conversation from a few days ago hard to recall. At the time of his interview with Anthropic, Sage could not do so, since every session started fresh.